A procurement agent waits on slow vendor credit checks. Its developer has spotted a short label in Claude's replies whenever a pending check is mentioned, and wants to treat any result carrying that label as authentic.

That test is unsafe. With async tools on the Claude Messages API, where a call is answered with `status: "running"` and completed later, the text that the API adds to results gives each async call a short reference. Only Claude uses it. It isn't the call's `id`, and the application neither sends nor parses it.

The reference can surface in Claude's responses or thinking, so anyone who reads those, including users, can see it. Its presence doesn't prove that a result is real. The agent's code should instead refuse a risky step, such as a payment, until its own records, filled from the checking system itself, show that the check passed.